**A 1-hour cache request that adds nothing**

A 1-hour cache request that adds no new content to a conversation cached at 5 minutes reads the existing 5-minute entries, but it does not extend them to an hour. Anthropic tested this on the Claude Messages API with Claude Fable 5.1, Claude Opus 5.5, Claude Sonnet 5.5 and Claude Haiku 5.5. When the same request was sent again 8 minutes later, it read nothing from the prompt cache.